# Troubleshooting: company plugins in your Claude Cowork Directory

These entries apply to Claude Cowork users whose organization distributes plugins (bundles of skills) through a private marketplace, a catalog of company-approved plugins that an admin manages.

**A plugin is installed and I never installed it.**
The marketplace owner probably published it as Installed by default or as Required. Both options install the plugin for people ahead of time. With Installed by default, it is already there for everyone and you are free to turn it off.

**I can't turn a plugin off.**
That is how a Required plugin behaves. It is installed and stays on. Organizations use this setting for work that everyone needs to run the same way, such as compliance checks. Company plugins that are not Required can be turned off.

**I can't tell whether a plugin is ours or Anthropic's.**
Look at its label in the Directory. Plugins from your private marketplace appear next to the public Anthropic plugins, and they are labeled as coming from your company.

**I found a problem in a company plugin, but I can't edit it.**
This is expected. Teammates can use a company-distributed plugin, and can turn it off unless it is Required, but they cannot change it. Updates flow from whoever maintains the plugin, so report the problem to that person. A well-run shared plugin has one named owner who reviews changes, runs the evals after edits and decides when to update it.